**Worked example: a user sync and a weekly report against the Zoom API**

The Zoom plugin's guide "Backend Automation with Server-to-Server OAuth" (in anthropics/knowledge-work-plugins) targets services that act across a whole Zoom account with no user interaction, for jobs such as managing meetings, producing meeting reports, and provisioning or deprovisioning users. Two of these jobs are shown in code, and both begin with `getZoomToken()`, the guide's helper that returns an access token.

The first job runs daily, reads new users from an HR system and creates each one in Zoom.

```javascript
cron.schedule('0 0 * * *', async () => {
  const token = await getZoomToken();
  const newUsers = await getNewUsersFromHR();

  for (const user of newUsers) {
    await axios.post(
      'https://api.zoom.us/v2/users',
      {
        action: 'create',
        user_info: {
          email: user.email,
          type: 1,
          first_name: user.firstName,
          last_name: user.lastName
        }
      },
      { headers: { Authorization: `Bearer ${token}` } }
    );
  }
});
```

The second job, `generateWeeklyReport()`, only reads. It sends a GET to `https://api.zoom.us/v2/report/users` with a Bearer token, sets `from` to the start of the week and `to` to its end, and returns `response.data.users`.

For rate limits, the guide supplies a wrapper that takes a request function and makes up to 3 attempts by default.

```javascript
const retryRequest = async (fn, retries = 3) => {
  for (let i = 0; i < retries; i++) {
    try {
      return await fn();
    } catch (error) {
      if (error.response?.status === 429) {
        await sleep(Math.pow(2, i) * 1000);
        continue;
      }
      throw error;
    }
  }
};
```

An HTTP 429 response leads to a pause that doubles with each attempt. Any other error is thrown again at once.